**Claude Approvals: what it is and how it can fail silently**

Claude Approvals is a check on GitHub pull requests that reports who still has to approve. Its result appears on the pull request under the name **Claude Approvals**. When Approvals can't run, it can post nothing at all, which means no check and no comment. A pull request with no sign of Approvals may therefore have a setup problem, such as a policy file in the wrong location or a GitHub IP allow list that refuses Approvals' requests.